The traditional software development lifecycle (SDLC), as Anthropic's 2026 Agentic Coding Trends Report describes it, has eight stages. Requirements and planning take days to weeks, system design takes weeks, and implementation and coding take weeks to months. Testing and QA (quality assurance) need days to weeks, code review needs days, and deploy and release needs days. Monitoring and observability is ongoing, and feedback and iteration is continuous. The report uses this list as the baseline before agentic coding tools.